**How to start with Claude for Excel on a spreadsheet you inherited**

Claude for Excel puts Claude inside the spreadsheet as a sidebar. From there it can read the whole workbook, including every tab, every formula and every relationship between cells, and you work with it in plain language to understand, fix and extend what is already there. These steps cover a first session.

1. **Check your plan.** Claude for Excel is available on all paid plans.
2. **Install it.** Go to the Claude for Microsoft 365 listing on Microsoft AppSource and install from there.
3. **Open the sidebar.** Press Ctrl+Option+C on a Mac or Ctrl+Alt+C on Windows.
4. **Ask for a tour before you edit anything.** The short version of the prompt is "Walk me through this workbook". A fuller version names what you want to learn:

```
Walk me through this workbook—what's on each tab and how do they connect?
```

5. **Read the map that comes back.** Claude describes the data flow, meaning the path that values take through the workbook: which cells feed which sheets, where the assumptions live and how the totals roll up.

Claude does not guess at this answer. It reads all of the sheets first and only then explains how they connect, which prevents the errors that come from incomplete context. For an HR headcount planning model with four tabs named Assumptions, Headcount, Compensation and Summary, that means all four are read before Claude describes how values travel from Assumptions through to Summary.